**Q: My notes say `/effort`, the post-compaction hook and naming a session at launch all landed in one Claude Code release. True?**

Your notes are right: all three were added in Claude Code 2.1.76. The `/effort` slash command sets the model effort level. The hook is called `PostCompact`, and it fires after compaction completes. For naming, the CLI gained `-n`, with the long form `--name <name>`, which sets a display name for the session at startup:

```bash
claude --name <name>
```

Replace `<name>` with whatever display name you want the session to carry.